When Anthropic has verified the identity of a plugin's developer, the Claude marketplace can show that through a developer tier called "Verified". One plugin carrying this tier is Ableton Knowledge, which is made by Ableton and lets users put questions to Claude about products such as Ableton Live, Push, Move and Note.